# Three endpoints, one set of data terms

Claude Managed Agents (beta) states its data handling terms for three paths: `/v1/agents`, `/v1/sessions` and `/v1/environments`. A request to any of them falls under the same two rulings, one on zero data retention (ZDR) and one on HIPAA. Outcomes, the beta feature in which an agent iterates toward a rubric while a grader evaluates each attempt, run inside sessions and follow these terms.

## Zero data retention

The status is "not eligible," with a single carve-out: self-hosted Managed Agents under Legacy ZDR. The carve-out names both self-hosting and Legacy ZDR, and no other arrangement qualifies. An outcome-oriented session that falls outside that case has no zero data retention.

Retention is visible in how sessions behave. A session is a stateful resource rather than a single request and response. After the last outcome evaluation, a developer can continue the session as a conversation or start a new outcome, and the session retains the history of the earlier one. The transcript remains stored until the developer deletes it. A `satisfied` result or a transition to `idle` does not remove it.

## HIPAA

Here the status is also "not eligible," and no exception is attached. The ruling applies to all Managed Agents sub-features. Outcomes are one of those sub-features, so they are not HIPAA eligible.

## The two rulings side by side

| Item | Status | Exception |
| --- | --- | --- |
| ZDR | Not eligible | Self-hosted Managed Agents under Legacy ZDR |
| HIPAA | Not eligible | None |

The self-hosted Legacy ZDR case belongs to the first row only and has no effect on HIPAA eligibility.